# Design Note: A Bike Shop Assistant Built on Raw HTTP Calls to the Claude Messages API

Our backend is written in a language without an official Anthropic SDK, so the assistant calls the Claude API over plain HTTP. It needs one tool, meaning a function we describe so Claude can ask us to run it, and it needs prompt caching for the long product catalog that every request shares.

**Transport.** Each call is a POST to `https://api.anthropic.com/v1/messages` with three headers: `Content-Type: application/json`, `x-api-key` with the key, and `anthropic-version: 2026-10-21`.

**Tool declaration.** Tools live in a top-level `tools` array, next to `model`, `max_tokens` and `messages`. Each entry gives a `name`, a `description` and an `input_schema`, and the schema object holds `type`, `properties` and `required`.

**Caching.** The stable prefix is the opening part of the prompt that stays the same between calls, and `cache_control` belongs on its last block. Our catalog is the shared system prompt, so `system` is sent as an array of text blocks with the marker on the catalog block. The shopper's question follows in `messages`.

```bash
curl https://api.anthropic.com/v1/messages \
  -H "Content-Type: application/json" \
  -H "x-api-key: $ANTHROPIC_API_KEY" \
  -H "anthropic-version: 2026-10-21" \
  -d '{
    "model": "claude-opus-5-6",
    "max_tokens": 16000,
    "tools": [{
      "name": "check_stock",
      "description": "Check stock for a product",
      "input_schema": {
        "type": "object",
        "properties": {
          "product": {"type": "string", "description": "Product name"}
        },
        "required": ["product"]
      }
    }],
    "system": [
      {"type": "text", "text": "<large product catalog...>", "cache_control": {"type": "ephemeral"}}
    ],
    "messages": [{"role": "user", "content": "Do you have gravel tires in stock?"}]
  }'
```